**My company has never used Smartling. Am I the intended user of its Claude marketplace plugin, or is it aimed at someone else?**

The intended users are people already working in Smartling. The plugin's listing names three roles: localization managers, project managers and engineers. What they have in common is wanting fast answers or bulk actions without leaving their AI assistant. The listing offers four examples of such tasks, which are checking a job's status, triaging quality issues, pulling a report and getting an instant translation. Someone with no existing work in Smartling falls outside the audience that the listing describes.